### What the `match`-based custom tool loop leaves unhandled

The simple streaming loop for Claude Managed Agents custom tools in Python matches on `event.type` and then on `event.evaluated_permission`:

```python
with client.beta.sessions.events.stream(session.id) as stream:
    for event in stream:
        match event.type:
            case "agent.custom_tool_use":
                match event.evaluated_permission:
                    case "allow":
                        ...  # run tool, send result
                    case "ask":
                        ...  # confirm, then run if approved
            case "session.status_idle" if event.stop_reason.type != "requires_action":
                break
```

Dropped streams and restarts are not handled. A tool error or a failed send stops the loop. If an interrupt closes a call before the tool starts, such as during approval, the tool runs anyway.